**`ChatEventListener` in the Zoom plugin's Windows Meeting SDK example**

`ChatEventListener` is the example chat listener in the partner-built Zoom plugin's guide to the Zoom Windows Meeting SDK. Its `onChatMsgNotification` override reads `chatMsg->GetSenderDisplayName()` and `chatMsg->GetContent()` and prints them through `std::wcout`. The example obtains the controller with `GetMeetingChatController()`, registers the listener, and sends a wide-string message.

```cpp
class ChatEventListener : public IMeetingChatCtrlEvent {
    void onChatMsgNotification(IChatMsgInfo* chatMsg) override {
        std::wcout << L"[CHAT] From: " << chatMsg->GetSenderDisplayName() 
                   << L", Message: " << chatMsg->GetContent() << std::endl;
    }
};

IMeetingChatController* chatCtrl = meetingService->GetMeetingChatController();
chatCtrl->SetEvent(new ChatEventListener());
chatCtrl->SendChatTo(L"everyone", L"Hello from bot!");
```